**Writing a teardown script in Go for Claude Managed Agents. My draft deletes the environment first and the sessions afterwards. Does the order matter?**

It does, and your draft has it reversed. An environment can be deleted only if no sessions reference it, so the environment step cannot run while those sessions still point at it. Move it to the end of the script. The Anthropic Go SDK call, in the beta namespace, is:

```go
_, err = client.Beta.Environments.Delete(ctx, environment.ID, anthropic.BetaEnvironmentDeleteParams{})
if err != nil {
    panic(err)
}
```

When some sessions have to stay, deletion is off the table for that environment. `client.Beta.Environments.Archive` is the alternative: it makes the environment read-only while existing sessions continue.